Who supplied a skill determines what type it is in the Claude apps. If Anthropic pre-built it for making documents, it is an Anthropic skill. One built by a company that partners with Anthropic, to go with that partner's MCP connector, is a partner skill. When an Owner on a Team or Enterprise plan rolled it out to the whole organization, it is organization-provisioned. Anything you wrote yourself for a specialized workflow is a custom skill.